**What is the Claude apps gateway, exactly?**

The Claude apps gateway is a control plane for running Claude Code on a cloud provider, and the organization hosts it itself. Three providers are supported: Amazon Bedrock, Google Cloud, and Microsoft Foundry. Its purpose is to give a company one place to manage its Claude Code deployments on whichever of those clouds it uses. Through the gateway, that deployment gains login with corporate single sign-on (SSO), policy enforced centrally, access based on roles, and costs attributed to individual users. Anthropic lists it in its changelog under IT and admins.